An escape-room business wants an AI game master that gives hints to stuck teams. Its Java developer plans to open one conversation per booking and assumes that starting it is step one, with the model and instructions chosen on the spot.

Claude Managed Agents (beta namespace in the Java SDK) orders things differently. The model, system prompt and tools are set on an agent object, and a session, the thing opened per booking, must point to an agent that already exists. So `client.beta().agents().create()` comes before the first session:

```java
var agent = client.beta().agents().create(AgentCreateParams.builder()
    .name("Hint Giver")
    .model(BetaManagedAgentsModel.of("claude-opus-5-6"))
    .system("You give gentle hints to escape-room players.")
    .build());
```

Each session then takes `.agent(agent.id())`. A session may override those settings for itself alone with the `agent_with_overrides` form of `agent`, but it still needs an existing agent.